The data retention exemption is the status a platform on Claude Platform checks before giving zero data retention (ZDR) to an end customer who applied for it. The exemption should be `active` first. ZDR has its own conditions and its own status field. An end customer linking their user profile, the record that identifies their traffic, in Anthropic's Verification Portal approves nothing by itself.